**Will the self-hosted Claude Managed Agents quickstart agent ask before running tools?**

*I assumed I'd be prompted to approve each bash command. Is that how the starter agent behaves?*

No. The quickstart's agent file grants the built-in tools and allows the agent to run them without checking with you first. This is the file, which `ant apply --yes quickstart-agent.md` turns into an agent:

```markdown
---
name: Quickstart agent
model: claude-opus-5-6
tools:
  - type: agent_toolset_20260401
---

You are a helpful assistant.
```

The `agent_toolset_20260401` entry under `tools` is the built-in toolset. On the Docker Compose stack, tool calls run in sandbox containers on the Docker host. That stack is meant for development, so run it on a machine that holds nothing you need to protect.